Trying a quick request against a just-created workspace is tempting, but on Claude Platform on AWS there is a case where it should wait. Organizations without a Legacy Zero Data Retention (ZDR) arrangement create the workspace before adding their bucket, so the feature isn't yet enabled at creation. They keep all requests away until they have turned on Enterprise Frontier Safeguards, the beta feature the workspace was made for.